**How often should I retest a custom Claude skill while I'm editing it?**

After every significant edit. Each time you make a meaningful change to the skill, such as rewriting the instructions in `SKILL.md` or reworking its description, run it on a real request.

If you use Claude Code, you can do this without uploading: keep the folder at `~/.claude/skills/my-skill/`, start `claude`, and either describe a task the description covers or type `/my-skill` to run it directly. With a skill uploaded to claude.ai or the desktop app, send prompts that should trigger it and review Claude's thinking to confirm it loads. Anthropic's `skill-creator` skill can measure whether the output is better with your skill.